`environment_id` has to follow the channel or workspace when an organization owner moves it onto a restricted runner pool in Claude Tag. From the moment of that move, each Terraform apply fails, and it keeps failing until `environment_id` in the resource's `settings` names the pool by its `ccpool_` ID. The matching channel or workspace data source reports that ID in `settings.environment_id`. This applies to the beta Claude Tag API, which only Claude Enterprise organizations can use.